Given a version ID such as `pluginver_01Km7tL4pR9xF5sU2zV3jP6q`, Python code can read that version's record from the Claude Enterprise Plugins API using a key with the `read:plugins` scope. The version goes first, positionally, and `plugin_id` follows as a keyword; the string `"latest"` may replace the ID. Attributes like `manifest_version` and `id` are then available on the result. The method is `client.organization.plugins.versions.retrieve`:

```python
version = client.organization.plugins.versions.retrieve(
    "pluginver_01Km7tL4pR9xF5sU2zV3jP6q",
    plugin_id="plugin_01Hq3vX8kZcN2mB7pR4tY9wL",
)
print(version.manifest_version)
```